**Who checks the dependency map in the Claude Code Migration Kit, and on which model?**

Two "skeptic reviewers" verify it. The kit's dependency-map prompt runs them in parallel, each with a separate context and a sample of files that doesn't overlap the other's. They run on the model filled into the `[reviewer model]` placeholder, which comes from the Model plan signed off at the feasibility gate. Letting the reviewers inherit the session's default model instead is treated as a deviation, and the prompt requires Claude to log it.